**Sample run of the fact-check dynamic workflow**

The Claude Cookbook's dynamic workflow fact-check, published July 22, 2026, included one sample run launched from the Python Agent SDK. The job covered 10 claims and four source files. Claude wrote a 79-line orchestration script for Claude Code's Workflow tool, and the last progress line logged 50 agent tool calls and 198,723 tokens at 52 seconds. The whole run completed in 1.3 minutes and cost $0.60. It reported four claims contradicted, two unverifiable and four confirmed.